Where did inference for a given Claude Messages API request take place? The response reports the geographic region next to the token counts such as `input_tokens` and `output_tokens`, in the object that covers billing and rate-limit usage. The field to read is `usage.inference_geo`, which applies to that single request and holds either a string or null.